A nearly flat score can still come with a much smaller bill. Anthropic's SWE-bench Pro subset showed 91.9% solved before one upgrade and 92.8% after, while each solved task cost 78% less; at the older model's prices the reduction was about 69%. Where older models already solve most tasks, cheaper attempts drive the saving. Both runs used default effort, the setting for how much the model thinks, calls tools and verifies, and that default is `high` on Claude Opus 5 and `medium` on its successor, Claude Opus 5.5.